**Q: I'd like to renew our MCP Tunnels server certificate from a nightly job, but I figured that means storing an Anthropic API token and minting a new cert every night. Is there a better way?**

Neither is necessary. In MCP Tunnels (private beta), `setup renew-cert` issues a new server certificate signed by the stored CA and makes no API call. Its `--renew-before` flag defaults to `0`, meaning always renew, but `720h` makes the command a no-op while more than 30 days remain:

```shell
docker compose run --rm setup renew-cert --output=dir:/data --renew-before=720h
```

`--output` accepts `dir:/path` or `k8s-secret:NAME` and defaults to `k8s-secret:mcp-gateway`. `--cert-duration` defaults to `2160h` (90 days). In a Compose deployment, the gateway polls the certificate file every 30 seconds and reloads it when it changes.